**Adding a tool after a thread's first reply**

An agent on Claude API message threads (beta header `message-threads-2026-08-12`) discovers after several turns that it needs another tool. The existing thread can't take the change, and the same holds for a new system prompt or fixed field. On a model with preserved thinking, build a new thread from the SDK helper's params and omit the thinking blocks, because forking would carry them along. Otherwise either route works: start from `thread.params`, or call `thread.fork()` and update the fork before it sends anything.